Nadia set `CLOUD_ML_REGION=global` for her startup's Claude Code setup, and one model now returns a "model not found" 404 error.

Some models on Google Cloud's Agent Platform (formerly Vertex AI) don't support global endpoints. Nadia can look up each of her models in Model Garden, in the Google Cloud console, and read the "Supported features" entry to see whether global endpoints are included.

For a model that lacks support, she has two remedies:

* Change the model. She names one that supports global endpoints through `ANTHROPIC_MODEL` or `ANTHROPIC_DEFAULT_HAIKU_MODEL`.
* Change the location for that model. She sets the model's `VERTEX_REGION_CLAUDE_*` variable to a region or a multi-region location. The exact variable name for each model appears in Claude Code's environment variables reference.